Two files are involved when you turn off risk detection, the agent review feature of self-hosted Claude Managed Agents, on a Docker Compose deployment. After resuming paused agents that should run again, which the console can't do afterward, set `serve: false` under `risk_detection` in the settings file. Then check `.env`, where one line overrides that file. Remove it and follow the Docker Compose restart step. The line to look for is `CMA_RISK_DETECTION__SERVE`.